**AWS account ID and region in Connect storage**

The AWS account ID and region that you enter when connecting a bucket for Enterprise Frontier Safeguards (EFS, in beta) must be the ones you deployed in. Check them when **Test setup** says "Anthropic could not assume the verify role" and your roles don't have fixed names, or the bucket has passed before. Changing either value means deleting the storage destination and connecting a new one. Also confirm that setup completed with the dialog's file or values. If you used a copy from elsewhere, connect a new destination with a new bucket name and the dialog's file.